The `/brand-voice:generate-guidelines` command in Tribe AI's Brand Voice plugin carries a warning about where to save its output. It tells Claude: "Do NOT use a relative path from the agent's current working directory — in Cowork, the agent runs from a plugin cache directory, not the user's project." The guidelines file, `.claude/brand-voice-guidelines.md`, is instead to be placed inside the working folder that the user selected in Claude Cowork.